**Tunnel name and tunnel domain**

The name field in the Claude Console's **Create tunnel** dialog is required for every MCP tunnel on Claude Platform (research preview). The name identifies the tunnel in three places: the tunnel list, the detail page, and the agent MCP server picker. The domain is a separate value that you don't choose. It is assigned automatically and has the form `abcd1234.tunnel.anthropic.com`.